A prompt tells Claude Sonnet 5 to bold the heading of the first chapter, and the remaining chapters come back unchanged. The model did what was written: it does not extend a one-item instruction to other items or guess at unstated requests. The fix is explicit scope, along the lines of "Apply this formatting to every section, not just the first one." This behavior is Claude Sonnet 5's literal instruction following, which is strongest when the effort parameter is set to a lower level.